**Where unresolved month-end problems are listed**

"No open action items — books are clean." is the one row a business sees when its month-end checklist in Anthropic's small-business plugin leaves no flags open. Otherwise each flag is recorded with its transaction date, its amount in the business's currency, the vendor or customer name, and a description of the problem and what to do about it. Flags fall into four categories: Missing Receipt, Duplicate, Reconciliation Flag, and Needs Attention, which covers uncategorized or unreconciled items. The month-end-prep skill collects them on the Action Items sheet of its close packet workbook.